Sending plain JSON in `output_config.format` leaves the cleanup to the developer: every object needs `additionalProperties` set to `false`, and unsupported features must be removed because they draw a 400 error from the Claude API. Claude's SDKs can also transform a schema for structured outputs, the feature that holds Claude's response to that schema. Java, PHP and Ruby each have options in this area. The name for this tooling is the structured outputs SDK helpers, which is where a PHP developer would look to learn how the SDK reshapes a schema and what choices exist.